**Review independence in the security-guidance plugin**

The security-guidance plugin for Claude Code does not ask the Claude instance that wrote the code to grade itself. Its per-edit check, which scans new file content for risky patterns, is a deterministic string match with no model involved. Its end-of-turn and commit reviews run as a separate Claude call with a fresh context and a security-focused prompt. That reviewer starts from the diff, has no investment in the original approach, and is instructed only to find problems. The review model can still miss issues.